High CPU usage in a Zoom Meeting SDK app can be approached by subscribing to fewer video streams, or by lowering quality where that is supported. Apps built on Component View, the web integration installed through npm, should also make sure they render no unneeded DOM or video elements. Some behavior is simply expected, so the limits of the device and browser need confirming. The partner-built Zoom plugin for Claude gives these steps for CPU, gallery view and low-end device questions in its Meeting SDK reference.